**Troubleshooting: colleagues cannot sign in to a new Claude for Government tenant**

**Symptom:** You administer the tenant and can get in, but other people in your agency cannot.

**Look for the banner first.** A **Resume setup** banner at the top of the tenant admin pages means that required setup steps are still incomplete. Its button opens the tenant setup wizard. If you find yourself in a different view, the footer links lead to the tenant view.

**Cause 1: no verified domain.** The domain in a person's email address is how Claude for Government identifies their tenant. Register at least one verified domain, or nobody else can sign in. A domain that Anthropic verified for you already counts.

**Cause 2: single sign-on is not connected.** Your own access proves little here. Before single sign-on is connected, tenant administrators and Primary Owners can request a single-use link by email from the sign-in page, and they are the only people able to sign in.

**Cause 3: no routing rule matches the person.** Routing rules select the organization that someone joins at sign-in. A new person with no matching rule is not let in at all. Make sure at least one rule covers your users; mapping your main email domain to your main organization takes a single rule and gets you started.

**Checking one address.** The full Identity and access page includes a preview tool that shows where a given email address would land. The same page is where you manage rules that match directory groups your identity provider has pushed over SCIM, so check there if you expected a group to place the person.